**The Keenable plugin: what it provides and what it contains**

Keenable is a plugin listed in the Claude marketplace, at claude.com/marketplace/plugins/keenable. Its listing describes two web capabilities: web search and clean page extraction. Both are delivered through Keenable's hosted MCP (Model Context Protocol) server. The listing pairs that server with skills for two kinds of work, everyday web research and cited multi-source research.

Three components appear under the listing's "What's included" heading. The first is a connector named Keenable, which connects to api.keenable.ai. The other two are skills, each of which comes with a description of the tasks it is meant for. They are named `keenable-deep-research` and `keenable-web`.

| Component | Kind | Detail |
|---|---|---|
| Keenable | Connector | Connects to api.keenable.ai |
| `keenable-deep-research` | Skill | One of two included skills |
| `keenable-web` | Skill | One of two included skills |

On access, the listing calls the plugin keyless and defines the word directly: "Keyless: no signup or API key." By that description, a person who adds the plugin to Claude does not have to sign up with Keenable and does not have to supply an API key in order to use it. The listing page offers an "Add to Claude" link for the plugin.